A robotics company on Claude Enterprise wants a searchable archive of organization events and of sessions its engineers run on their own laptops. The developer's project plan reads: build the archive, get a key, and switch on the service at launch.

The order should change, since enabling the Compliance API is the first setup step and it does more than open endpoints. Enablement starts activity recording. For Claude Enterprise organizations it also starts transcript capture for local sessions, meaning sessions on users' machines.

She moves enablement to the top of the plan. The primary owner enables the API on the claude.ai API settings page (**API** under **Organization settings**), or a parent organization owner does so at `admin.claude.com/api-keys` if the parent is enrolled in Centralized Management. Creating the Compliance Access Key comes afterward.